On Monday morning, Sofia finds that all Claude calls from one workspace fail with HTTP 400. Over the weekend, her infrastructure team both tidied up old keys and tightened network rules, and she doesn't know which change is to blame.

The workspace uses a customer-managed encryption key (CMEK), and the Claude API's Messages API (`POST /v1/messages`) separates the two causes in `error.details.error_code`:

- `cmek_key_disabled` means the workspace's key is disabled or revoked. The fix is to re-enable the key and then retry.
- `cmek_key_network_blocked` means the key management service's network access controls blocked the request to the key. The key itself may be healthy.

If Sofia sees the first code, she turns the key back on. If she sees the second, the network access controls are the place to look.